An application on the Claude API sometimes needs a tool that its developer does not host, because another company runs the service behind it. If that company has deployed a remote MCP server, which makes its services and tools reachable through the MCP protocol, the developer can connect Claude to it. The server is a third-party service, so the developer should first look over its security practices and terms and proceed only if it is trusted. The connection itself is made through the Anthropic MCP connector API.